The Claude login screen presents two options for getting into a Claude account: "Continue with Google" and "Continue with email." The first signs a person in with their Google account credentials, and the second sends a login link to an email address. Both options appear when Claude is opened in a web browser at claude.ai, in the Claude desktop app, or in a Claude mobile app.